`previous_link_permission` and `previous_scope` are optional fields (string or null) on the `design_project_sharing_updated` activity, which the Compliance API returns from `GET /v1/compliance/activities` when a Claude Design project's link-sharing settings change. The first says what people opening the project through its link could do before the change. The second says who the link was set to work for beforehand. `previous_scope` reports the setting stored on the project, so organization-level settings may have restricted further who the link actually admitted. It can also contain the legacy value "public".